**My search agent's history keeps swelling with results it has already read. Is there a quick switch I can flip in the Python SDK?**

Tool result clearing, a beta strategy of Claude API context editing, needs two additions to `client.beta.messages.create`: the beta name in `betas` and an edit that gives only the strategy type.

```python
response = client.beta.messages.create(
    model="claude-opus-5-6",
    max_tokens=4096,
    messages=[{"role": "user", "content": "Research battery recycling"}],
    tools=[{"type": "web_search_20250305", "name": "web_search"}],
    betas=["context-management-2025-06-27"],
    context_management={"edits": [{"type": "clear_tool_uses_20250919"}]},
)
```

Every option you leave out takes its default value. Clearing begins once the prompt exceeds 100,000 input tokens (`trigger`), and the 3 most recent tool use/result pairs remain (`keep`). The oldest results are cleared first, and each is replaced with placeholder text telling Claude it was removed.